What has to happen before and after you shut down one of several installs of a Claude Enterprise MCP tunnel? Three things come first: identify the installs sharing its certificate authority (CA), relocate the CA when added hosts are staying, and confirm that a remaining install works. The shutdown is fourth. Three cleanup tasks follow it in order: token revocation, CA revocation when nothing else relies on that CA, and credential deletion. Together these seven steps form the procedure for removing one cluster or host.